Prompt caching and batch processing discounts do not shrink as a Claude request gets longer, on models that include the 1M token context window at standard pricing. Those models are Claude Mythos Preview and Claude 4.6 and later models other than Claude Haiku 5.5. For them, both discounts apply at their standard rates over the whole window. Batch processing is a 50 percent discount on input and output tokens, while the price of a cache read differs by model.